`claude_tag_user_id` identifies the member that Claude Tag (Claude in Slack) usage is attributed to, on the Claude API's beta endpoint `GET /v1/organizations/analytics/usage`. The value is a Slack user ID such as `U0123ABCDEF`, not a claude.ai user ID. It is null for usage that isn't Claude Tag, and for Claude Tag usage not attributed to a single user, for example `monitoring` usage and `proactive` usage that Claude initiated. Per-user rows can therefore sum to less than the Claude Tag total. The dimension cannot be combined with `group_by[]=rbac_group_id` or the `rbac_group_ids[]` filter.